The Claude Team plan for scientists, announced by Anthropic on Aug 27, 2026, offers verified labs two kinds of seat for one year. Standard seats are free. Premium seats cost $15 per month and come with 5x usage limits. Both prices apply to labs that have been verified, and both are set for that one-year term.